A game studio does all its work in AWS and wants an agent that goes through crash logs overnight and writes up likely causes. The lead developer assumes that a hosted agent harness from Anthropic is reachable only by calling the Claude API directly.

Claude Managed Agents, the pre-built agent harness that runs in managed infrastructure, is offered in four places, in beta on each:

- Claude API
- Amazon Bedrock
- Claude Platform on AWS
- Claude Models on Google Cloud (Anthropic managed)

So the studio can look at Amazon Bedrock or Claude Platform on AWS, using credentials for that platform. One caution applies: on the three cloud platforms, some features and session behavior differ from the Claude API. The developer should check the differences for the chosen platform before assuming that a design worked out on the Claude API carries over unchanged.